"Got my approval check working in a `send_email` handler for the Go tool runner. Now the rest: the user says yes, and then either the mail server fails or the message goes out. How do I report each case to Claude?"

Once the gate passes, the handler does the work and has two exits:

```go
if err := sendEmail(input.To); err != nil {
    return anthropic.BetaToolResultBlockParamContentUnion{}, err
}
return anthropic.BetaToolResultBlockParamContentUnion{
    OfText: &anthropic.BetaTextBlockParam{Text: "sent to " + input.To},
}, nil
```

On failure, it returns an empty `anthropic.BetaToolResultBlockParamContentUnion{}` with the `err` from your own `sendEmail` function. On success, it fills the union's `OfText` variant with a pointer to an `anthropic.BetaTextBlockParam` holding the confirmation text, and the error is `nil`. The Go SDK's tool runner, which is in beta, then appends the tool result for you.